# Code Reading: Zoom's Official React Sample

The zoom-meeting-sdk-web skill in the partner-built Zoom plugin reproduces the pattern of zoom/meetingsdk-react-sample, Zoom's official React sample for the Zoom Meeting SDK for Web, and describes it as imperative initialization rather than React hooks.

Two calls run at module level, outside the component:

```tsx
ZoomMtg.preLoadWasm();
ZoomMtg.prepareWebSDK();
```

A button click POSTs `meetingNumber` and `role` to an auth endpoint and hands the returned signature to this function:

```tsx
const startMeeting = (signature: string) => {
  document.getElementById('zmmtg-root')!.style.display = 'block';

  ZoomMtg.init({
    leaveUrl: window.location.origin,
    patchJsMedia: true,
    leaveOnPageUnload: true,
    success: () => {
      ZoomMtg.join({
        signature,
        meetingNumber,
        userName,
        passWord,
        success: (res) => console.log('Joined:', res),
        error: (err) => console.error('Join error:', err),
      });
    },
    error: (err) => console.error('Init error:', err),
  });
};
```

**Timing.** The join waits for init to succeed. The skill's troubleshooting table applies similar timing to listeners: when callbacks do not fire, ensure `inMeetingServiceListener` is called after init success. The table also says a signature error at join calls for verifying signature generation and checking the sdkKey format, and that missing HD video calls for the SharedArrayBuffer headers and a browser support check.

**Cleanup.** No `useEffect` or other lifecycle hook appears. The SDK's `leaveOnPageUnload` option does the cleanup.

**Gotchas from the official samples.** Top-level `preLoadWasm()` may cause issues with server-side rendering (SSR). In production, `useRef<HTMLDivElement>` should replace `getElementById`. Failures are silent without error state, so the skill advises adding `useState` for errors. Where a component calls `createClient()` in its body, the call repeats on each render, and `useRef` should persist the client.